Halfway through upgrading a software library, a developer needs to know what changed in the latest version, and she also has a link to a documentation page that she wants read. The skill that matches both needs is keenable-web, one of two skills in the Keenable plugin on the Claude marketplace. It searches and reads the web with Keenable. The listing says to use keenable-web when a task needs current information, sources for a claim, documentation, release notes, news, prices, or the content of a known URL. Her first request is a case of release notes, and her second involves both documentation and the content of a URL she already has.